**After asking the agent to halt a run**

You ask a Claude Managed Agents (beta) agent to halt a workflow run, the background execution of a program it wrote, and it does. The ending event looks just as it would had the session been archived, so it can't be used to infer who or what ended the run, and other causes are possible too. The `result` on `workflow_run.status_ended` in these cases is `{"type": "stopped"}`.